A platform administrator's team connects several MCP servers to Claude Code and adds new ones often. He wants his validation script to look at write operations before they happen, without editing a list of server names each time.

One regular-expression matcher on a Claude Code `PreToolUse` hook does it. MCP tools are named `mcp__<server>__<tool>`, and `mcp__.*__write.*` matches any tool whose name starts with `write`, whichever server it comes from. It can sit beside a second matcher group, here one that logs all memory server operations:

```json
{
  "hooks": {
    "PreToolUse": [
      {
        "matcher": "mcp__memory__.*",
        "hooks": [
          {
            "type": "command",
            "command": "echo 'Memory operation initiated' >> ~/mcp-operations.log"
          }
        ]
      },
      {
        "matcher": "mcp__.*__write.*",
        "hooks": [
          {
            "type": "command",
            "command": "/home/user/scripts/validate-mcp-write.py"
          }
        ]
      }
    ]
  }
}
```

The pattern goes by tool name, so a tool whose name begins with another word is not matched.